**Q: My CI job in claude-agent-sdk-python calls Claude and needs to reach a new host. Where are the permitted hosts listed, and what should I avoid touching?**

The list is in `.github/egress-firewall.yaml`. In the anthropics/claude-agent-sdk-python repository, that file is the network allow list: it names the hosts that jobs calling Claude may reach, besides any that GitHub's firewall allows by default.

The repository's CLAUDE.md gives two instructions about it. When you add a host, follow the header of that file. And keep this setting in place:

```yaml
mode: enforce
```

`mode: enforce` is what makes the firewall block the rest, meaning the hosts that are neither on the list nor allowed by GitHub's firewall by default.